**Q: Let me check I've got this straight for the Email Agent Demo: an action waits for me to click it, and a listener fires by itself?**

Yes, that is the key difference in Anthropic's Email Agent Demo. Actions are user-triggered, meaning they run when the user clicks them in the chat. Listeners are event-triggered, so they run automatically. The action-creator skill builds the first kind: reusable, user-specific templates whose instances appear as buttons in the conversation. If you want to decide each time when a payment reminder goes to ACME Corp, an action fits, since it executes on your click. Behavior that should happen automatically in response to an event is what a listener covers.